Idempotency, the property that repeating an operation is safe, is a recommended trait of scripts bundled in Agent Skills. It matters because agents may retry commands. A script built around "create if not exists" is safer than one built around "create and fail on duplicate," since the second kind returns a failure when a retry finds that the item already exists.